Before launch, the founder of a language-exchange app wants a monthly cost estimate for its Claude Haiku 4.5 features: live chat corrections that reuse one long prompt, plus a nightly job that scores the day's conversations. Her draft multiplies every token by one flat rate.

Claude Haiku 4.5 has several rates, each per million tokens (MTok). Input is $1 / MTok and output is $5 / MTok. With prompt caching, writing to the 5-minute cache is $1.25 / MTok, writing to the 1-hour cache is $2 / MTok, and reading from the cache on this model is $0.10 / MTok. The Batch API halves input and output prices.

So 10 MTok of uncached input and 2 MTok of output cost $10 plus $10, or $20. Sent as the nightly job through the Batch API, the same volume costs $10.